No new logins and no extra setup are needed to bring Webex content into Claude, according to the Webex for Claude listing in the Claude marketplace. The listing explains that access goes through the user's existing Webex account. The integration that it describes this way is the Webex Suite MCP, which covers meetings, messages and Vidcast videos.